A platform engineer at a real-estate listings site runs an internal gateway that forwards traffic to the Claude API. She labels each route with its data handling terms so that product teams can look them up. A team has just begun running agents in hosted containers, and she needs to know which paths to tag.

That traffic belongs to Claude Managed Agents, a beta feature that requires the header `managed-agents-2026-04-01`. Its data handling status applies to three endpoints:

```
/v1/agents
/v1/sessions
/v1/environments
```

All three get the same label. They are not eligible for zero data retention (ZDR), apart from self-hosted Managed Agents under Legacy ZDR, and they are not eligible for HIPAA. Tagging only `/v1/sessions` would leave the catalog incomplete, because the agent endpoint and the environment endpoint, which holds sandbox configurations, share that status.